**We finished the OAuth setup for our tunnel. Who proves it works, and where?**

*Our Owner added the connector for an MCP server behind an MCP tunnel in Claude Enterprise. My identity provider is corporate-network only. What's my next move?*

Run the sign-in yourself. Use a device that can reach the authorization endpoint, which is the authorization server's sign-in URL that your browser opens. If that endpoint is on your corporate network, the device has to be on that network too. In claude.ai, go to your own connector settings and connect the MCP server's connector. The device matters because the browser calls the authorization endpoint, while Claude calls the token endpoint. A browser can't load a tunnel hostname, since it accepts connections only from Claude.